"Caching gave us most of it," claims one developer on a chess-commentary service. "No, it was the shorter replies," says another. Both changes were kept in their Claude API pipeline, and the report needs a line on what each contributes.

How that line is written depends on how the changes were tested. If each one was measured alone against the current setup, the report gives its own measured ratio and labels it as measured alone. Those ratios shouldn't be summed, since effects don't simply add. If the configuration came out of a search over configurations, the report shows how the result moves when that change alone is removed.

These lines go under each headline result in the report. No billed run is made just to fill them in, so the team reports from the runs it already has.